**Postmortem sketch: a spend figure that came out too low**

This hypothetical case concerns a budgeted `/claude-api hillclimb` run, which iterates on a Claude-powered app against a fixed eval.

**What happened.** The status table's `spend` column showed less than had been billed. The loop had kept one running total and increased it whenever a case succeeded. Several attempts had failed after being billed, and none of them reached the total.

**Cause.** Two rules were broken. Cumulative spend is not supposed to be a maintained counter, and failed attempts count toward it, because a call that fails after billing has still cost money.

**Correction.** The total is recomputed from the files on disk:

```
cumulative spend = sum(cost_usd) over every vN/results.jsonl
                 + billed usage of failed attempts in each variant's errors.jsonl
```

Here `vN/` is the directory for one variant, `results.jsonl` holds its per-case results, and `errors.jsonl` is the sidecar file in which failed attempts are recorded.

**Where `cost_usd` comes from.** The value depends on the tooling. When the full report viewer is on disk, the viewer derives it. Without that viewer, whoever runs the loop computes it from each row's `model` × `usage`. Both the `$/run` column and the `spend` column are built on it.

**Where the corrected figures appear.** They go into the last two columns of the status table, whose layout is round, change (one line), test, train, s/turn, out toks, tool calls, `$/run`, spend. In rows after the round-0 baseline, `$/run` also shows a ratio to baseline, such as `(1.1×)`.